**Q: Why does the product-legal launch review stop non-lawyers and ask about an attorney before clearing anything?**

The launch-review skill in Anthropic's claude-for-legal repository gives its reason in the message it has Claude show to non-lawyer users: "Clearing a launch is a legal act — once the product ships, the company is committed to the legal posture documented here." Shipping commits the company to the position that the review sets out, so the product-legal plugin asks for attorney review before a clearance. The gate accordingly covers the two calls that clear a launch, "Clear to ship" and "Ship with conditions", and applies when the user's role in the plugin config is Non-lawyer.